**What narrower routing costs for Claude 4.5 and later**

Restricting where requests run has a price on Claude Models on Google Cloud (Google managed): 10 percent above the global endpoint, for Claude 4.5 and later models. It applies to multi-region endpoints (`"us"`, `"eu"`) and to regional ones, where it reflects the infrastructure cost of dedicated regional capacity. Whichever of the three types a team picks, it can send pay-as-you-go traffic. A team that wants provisioned throughput has to look up the specific model's page in Google Cloud's documentation to see which types offer it.